**Three chores around every request in a regatta scorer**

The scoring assistant for a sailing club talks to Claude over plain HTTP. Its author calls `POST /v1/messages`, checks whether Claude asked for a tool, runs the tool, adds the result to the conversation, and posts again. He would like to spend his evenings on handicap rules and leave this cycle to someone else.

What he has written is an agent loop on the Messages API, and Claude Managed Agents replaces most of such code with managed infrastructure. After the move, a session stores the history server-side, built-in tools run automatically in a sandbox, and the session emits `session.status_idle` when the agent has nothing left to do. His code sends events, receives events, and still runs any custom tools.

Managed Agents is a beta product with the beta header `managed-agents-2026-04-01`. On Amazon Bedrock, parts of the migration differ.